A person who wants Claude to begin designing a 3D model can make the request in a chat by asking it to use 3D Builds. The sidebar offers another route, which runs from opening either Your library or Artifacts to selecting + and then picking 3D Builds. Both paths lead to Claude 3D Builds, which Anthropic announced as a beta on Dec 21, 2026.